A first email to a cold prospect, a follow-up message, the executive summary of an enterprise proposal and a post for LinkedIn are different writing jobs, and each has its own worked sample of generic text rewritten in a brand's voice. These four are among the content types covered in before-after-examples.md, which belongs to the brand-voice-enforcement skill of the Brand Voice plugin, built by Tribe AI for Claude Cowork and published in the GitHub repository anthropics/knowledge-work-plugins.